A travel startup prototyped its itinerary planner with direct Messages API calls and is now rebuilding it on Claude Managed Agents. The team wants the agent to spend tokens the way the prototype did, and assumes that leaving settings blank will achieve that.

The relevant control is effort, the parameter that sets how many tokens Claude spends when responding. Its location depends on the product. The Messages API takes it as `output_config.effort` on the request. Managed Agents takes it as `effort` in one of two places: on the agent's model object, or in a session's model override.

Leaving it blank is where the assumption can fail. Managed Agents applies a default level when no value is given, and for some models that default isn't the one the Messages API uses. To run at the prototype's level, the team sets `effort` explicitly to that level on the agent's model object.